**Typing in a document while Claude changes it**

There is no need to stop working while Claude edits a Google file, because both can make changes at once. Claude reads the latest content again ahead of every edit it makes, but when a file has a lot of activity, the outcome deserves a check. This is part of Claude's live editing for Google Docs, Sheets, and Slides.